**Telemetry destination IAM actions on Claude Platform on AWS**

Claude Platform on AWS maps telemetry destination routes to IAM actions in the `aws-external-anthropic` namespace. The collection route is `/v1/organizations/telemetry_destinations`, and each action below authorizes one method and path. Paths that begin with `/{id}` are relative to the collection, where `{id}` identifies a single destination.

| Action | Route |
| --- | --- |
| `CreateAccountTelemetryDestination` | `POST` collection |
| `ListAccountTelemetryDestinations` | `GET` collection |
| `GetAccountTelemetryDestination` | `GET /{id}` |
| `UpdateAccountTelemetryDestination` | `POST /{id}` |
| `DeleteAccountTelemetryDestination` | `DELETE /{id}` |
| `TestAccountTelemetryDestination` | `POST /{id}/test` |
| `ListAccountTelemetryDestinationWorkspaces` | `GET /{id}/workspaces` |